The lead developer at a video game studio wants to build with Claude and have the newest developer features from the start. The studio's finance person has one wish, which is to avoid setting up a separate bill outside AWS.

Claude Platform on AWS fits both wishes. It gives access to the full Anthropic API, the interface through which developers' code calls Claude, while AWS handles billing and sign-in. Anthropic describes it as "Built for teams that want frontier developer features from day one."

In practice the developer builds on the complete Anthropic API, the team signs in through AWS, and the charges come through AWS. Claude Platform on AWS is one of four paths presented in Anthropic's on-demand webinar "Enterprise Transformation with Claude on AWS: Paths to Production", and it is distinct from Claude on Amazon Bedrock, where AWS serves Claude.